**Routine effort level and the setup script Bash editor**

The model picker for routines gained an effort level in Claude Code 2.1.312, released October 27, 2026; it appeared when creating or editing a routine that runs in the cloud. The setup script box in cloud environment settings gained a Bash editor in the same release, with colors, line numbers and a Copy button. Both additions were for Claude Code cloud sessions.